# Reviewer's checklist for a `/research-synthesis` report

This checklist compares a finished report with the template and tips of the research-synthesis skill in Anthropic's Design plugin (repository anthropics/knowledge-work-plugins).

**Wording of findings**
- Check that what users did is kept distinct from what it is taken to mean. In the skill's example, "5 of 8 users clicked the wrong button" counts as an observation and "The button placement is confusing" counts as an interpretation.
- Look for vague quantities. The skill contrasts "Most users", which is vague, with "7 of 10 users", which is specific.

**Tables**
- In Insights → Opportunities, each row should fill four columns: Insight (what was learned), Opportunity (what could be done), Impact and Effort. The last two take High, Med or Low.
- In User Segments Identified, each row should give Segment, Characteristics, Needs and Size, the size being a rough percentage.

**Recommendations and caveats**
- Confirm that recommendations are ranked high, medium and lower priority, each with its reason, and that the high-priority one names the findings behind it.
- Confirm that the report ends with open questions for further research, followed by methodology notes on how the study was run and any limitations or biases.

**Analytics, where connected**
- This item applies only if a product analytics tool (placeholder `~~product analytics`) is connected. The skill then tells Claude to validate qualitative findings against usage data and behavioral metrics and to quantify the impact of the pain points identified, so check that the report does both.